Some companies give restrictive covenants only to selected hires, so the first question about a covenant in an offer is whether this person should receive one at all under company policy. Research into the jurisdiction's overlays comes second. This house-policy-first sequence is what the `hiring-review` skill tells Claude to follow, drawing the policy from the CLAUDE.md configuration file of the employment-legal plugin in Anthropic's claude-for-legal repository.